Call preparation that took a seller hours came down to minutes with SAMI, the sales agent Cox Communications runs on Claude. In marketing, speed to market was 55% faster, efficiency was 40% higher, and conversion showed an early indication of a 2-point lift; the capacity gained went toward new growth instead of cuts. Cox credited those marketing figures to its Claude-based marketing suite in an Anthropic case study dated June 29, 2026.